**Editing a draft key policy for Claude Platform: four sentences corrected**

An engineer drafted rules for a workspace that has a customer-managed key (CMEK), a key kept in the organization's own key management service that Anthropic uses to encrypt its data. Organizations get CMEK through Enterprise Frontier Safeguards (in beta) or Enterprise Data Controls. Four lines needed rewriting.

**Draft:** "After each rotation, update the key in the Claude Console."
**Revised:** "Rotate the key material within the same key. Nothing changes in the Claude Console." The workspace stays attached to that key throughout.

**Draft:** "To adopt a new key, select it on the existing workspace."
**Revised:** "Create a new workspace with the new key, then move traffic to it." Attachment is permanent on Claude Platform, and a key can be neither detached nor swapped.

**Draft:** "To cut off access, disable or delete the key, whichever is quicker."
**Revised:** "Revoke or disable the key when access may be needed again." Once a revoked or disabled key stops working, Anthropic can't decrypt the data it protects, and that lasts until the key is re-enabled or Anthropic's access is restored. A deleted key offers no such way back.

**Draft:** "Re-enabling the key puts everything back as it was."
**Revised:** "After re-enabling, account for failed requests and elapsed retention." Requests that failed while the key was revoked or disabled aren't retried, and retention periods didn't pause during the gap.